A consistent naming pattern across a collection of Agent Skills has four benefits. The Skills become easier to reference in documentation and conversations, their purpose can be understood from the name, multiple Skills are simpler to organize and search, and the library stays professional and cohesive. Mixing patterns within one collection is something to avoid. For example, a collection that has `processing-pdfs` should name its spreadsheet Skill `analyzing-spreadsheets`, keeping the same verb + -ing form.